CMEK coverage inside a customer-owned bucket is partial. In a Claude Platform workspace that has both customer-owned storage and a customer-managed key (CMEK, the key from your key management service that is attached to the workspace), the type of data decides which keys apply. Sealed Safety Data is encrypted under the CMEK and under the bucket's key. Transcripts and Safety Cases are encrypted by the bucket's key only, so the CMEK doesn't protect them there.